Setting `betas=["mcp-client-2026-11-21"]` in the Anthropic Python SDK enables a beta capability of the MCP connector: receiving images such as charts and screenshots from Model Context Protocol (MCP) tools. It must be the request's only MCP beta header. The model, here `claude-opus-5-6`, receives each image before your code can inspect it, and an image can hold text meant to steer Claude, so connect only servers you trust.

```python
import anthropic

client = anthropic.Anthropic()

response = client.beta.messages.create(
    model="claude-opus-5-6",
    max_tokens=4096,
    messages=[{"role": "user", "content": "Chart open tickets by month."}],
    mcp_servers=[
        {
            "type": "url",
            "url": "https://example-server.modelcontextprotocol.io/sse",
            "name": "example-mcp",
            "authorization_token": "YOUR_TOKEN",
        }
    ],
    tools=[{"type": "mcp_toolset", "mcp_server_name": "example-mcp"}],
    betas=["mcp-client-2026-11-21"],
)
```